A bioinformatician is turning a nested results file into a table and cannot decide what one line should stand for: a run, an instrument or a single reading. He also wonders where to put the analyst's name, which appears only once in the file.

The instrument-data-to-allotrope skill, in the Bio-Research plugin of Anthropic's knowledge-work-plugins repository, settles this in its guide to flattening ASM (hierarchical JSON) into 2D CSV. Its core principle is that each measurement becomes one row, and metadata is repeated per row. The analyst, the measurement time and the instrument details therefore appear on every line, as in the guide's cell-counting output:

```csv
sample_id,viable_cell_density,viable_cell_density_unit,viability_percent,analyst,measurement_datetime,instrument_serial_number,instrument_model
Sample_A,2500000,(cell/mL),95.2,jsmith,2024-01-15T10:30:00Z,VCB001,Vi-CELL BLU
Sample_B,1800000,(cell/mL),88.7,jsmith,2024-01-15T10:30:00Z,VCB001,Vi-CELL BLU
```

Two measurements yield two rows, and `jsmith`, the timestamp, `VCB001` and `Vi-CELL BLU` are written on both.